Finance at a regional electric utility wants one Claude spend total per cost center. So far a developer has approximated it by asking teams to put a code in their claude.ai project names and parsing those names. Before replacing that, the architecture review asks what the supported option is and how mature it is.

Project tags fit. A tag is a label on a claude.ai project, such as `cost_code` set to `CC-4410`, and reports group Claude Enterprise usage and cost by it. The Admin API lets the utility's own systems set tags. For the review: that API is in beta, its beta header is `ce-project-tags-2026-10-09`, and it's available to eligible Claude Enterprise organizations. The Claude Help Center article "Track spend by cost code with project tags" explains how to find out whether an organization is eligible. A Claude Console organization would instead break down cost by workspace with the Usage and Cost Analytics API.